Prompt-free login is a condition for running a Claude Desktop SSH session in a container: `ssh` must sign in as the container's user with no prompt. Inside the container, install the OpenSSH server and provide a host key that survives image rebuilds. These three requirements apply when Desktop reaches the container through a `ProxyCommand` entry in `~/.ssh/config`.